A QA lead named Osei was preparing a team discussion on builds that pass when they should fail. He wanted a short example in which nothing alerted anyone.

The On-Call Kit (GitHub repository anthropics/oncall-kit) contains one in `test-fixtures/corpus/threads/INC-2031.md`, a thread labeled as a fictional test fixture. It opens with a report that "a change that must fail unit tests just merged green" and that no alert fired that the reporter could see. This is a silent failure in CI, the automated pipeline that tests changes before they merge.

The responder states the root cause as "skip-filter over-match after refactor": a filter for skipping tests matched more than it should have once the code was refactored. The fix was to revert the filter, and the count recovered afterward. Osei can use the scenario as long as he presents it as fiction.